To learn whether a session is being recorded, paused or not recording at a given moment, a Zoom Video SDK for Web app reads the status from the recording client, which `client.getRecordingClient()` provides. The result is matched against `RecordingStatus.Recording`, `RecordingStatus.Paused` or `RecordingStatus.Stopped`, with `RecordingStatus` imported from the `@zoom/videosdk` package.

```javascript
import { RecordingStatus } from '@zoom/videosdk';

const status = recordingClient.getCloudRecordingStatus();
```

The method that supplies the value, as shown in the Zoom plugin's cloud recording guide, is `getCloudRecordingStatus()`.